**Q: I've lost track of the docs and trackers people have shared with me in Claude. Do I have to scroll through old chats? Also, are there templates anywhere?**

Go to the artifacts tab in Claude, which answers both questions. Artifacts are the documents, slide decks, trackers, dashboards, and other items created with Claude from a chat. The tab gives you access to all the artifacts you've made and all the ones that have been shared with you.

The same tab is where you start from a template when you want to begin a new artifact that way. What you can make and share depends on your Claude plan.